Dispatchers at a plumbing company type things like "send someone out for a burst pipe." The tool that handles this is described as "Creates WO entity," and the assistant's lookups rarely surface it.

The assistant uses Claude Platform's tool search tool, so tools marked `defer_loading: true` are found by searching their names, descriptions and arguments. Descriptions should therefore be clear and contain the keywords that users choose when describing tasks:

```json
{
  "name": "jobs_create_work_order",
  "description": "Send a plumber out: dispatch a technician for a leak, burst pipe, clog or repair visit",
  "input_schema": { "type": "object" },
  "defer_loading": true
}
```

The rewrite is a first pass. Developers should monitor which tools Claude discovers and refine descriptions from that record. Each search result lists discovered tools in a `tool_references` array, so the developer logs those names beside the dispatcher's message and adds missing words wherever the right tool is absent.